**Q: Honestly, why not register our MCP client with every server up front, or let users do it themselves? It seems so much simpler than all this metadata business.**

Both versions of that idea run into trouble, and SEP-991, the Model Context Protocol (MCP) proposal created 2025-07-07, names the problem with each. Pre-registration means manually registering a client with each server. When developers do it, it is impractical, because a server may not even exist at the time the client ships. When users do it, the experience is poor, because they have to manage credentials by hand. These limits matter since MCP clients frequently connect to servers they have never encountered. SEP-991 still calls pre-registration optimal where a relationship already exists. The proposal is a Final, historical record, so consult the current MCP specification for requirements.